**When the lowest cost figure does not win**

The cheapest result in Claude Academy's August 2026 demo eval, $0.0009 per completed task, was ruled out. It belonged to Claude Haiku 4.5, whose 84% score fell below the 90% accuracy floor that the fictional consultancy Meridian required of any model it would ship. Two models with 50 of 50 remained, one at $0.0046 per completed task (Claude Opus 5) and one at $0.0020. Meridian took the less expensive of the pair, Claude Sonnet 5.